**`TraceContext.text_map_propagator` without the Anthropic Ruby SDK**

`OpenTelemetry::Trace::Propagation::TraceContext.text_map_propagator` returns the propagator whose `inject` method puts the active span's trace context into a set of request headers. It applies when Ruby code calls the Claude API without the Anthropic SDK, over raw HTTP or through another client. Sending the request with those headers connects the Claude API's spans to the application's OpenTelemetry trace. In the line below, `headers` stands for the headers of the outgoing request.

```ruby
OpenTelemetry::Trace::Propagation::TraceContext.text_map_propagator.inject(headers)
```